More than 70% lost at a single funnel stage is the point at which a drop-off outranks everything else in a growth report, including revenue, whether revenue rose or fell. Rather than opening with revenue and channel mix and mentioning stage conversion further down, Claude is to open with that stage. The instruction appears in the gotchas file of the growth-pulse skill, which ships in Anthropic's small-business plugin.